**Can I decode an Opus 5.6 advisor's output?**

*I wanted a debug panel showing what the advisor told the main model. Reading `.text` gives nothing with Opus 5.6. Is there a key or SDK helper to decrypt it?*

You cannot read that payload. In the Claude API advisor tool (beta), an encrypting advisor such as Claude Opus 5.6 returns `advisor_redacted_result` as the `content` of the `advisor_tool_result` block. The advice is under `encrypted_content`, so code that reads `.text` unconditionally gets nothing back.

The only use for the payload is replay: append the full `response.content`, including the `advisor_tool_result` blocks, to `messages` on the next turn. Have the panel check the content type and show `text` only for `advisor_result`. Readable advice needs a plaintext advisor such as Claude Opus 4.8, provided your request's `model` accepts it.